A platform engineer validates her company's Claude Desktop configuration in a build pipeline before serving it. One tool server passed every check and still never appeared on employees' machines.

From Claude Desktop v5.11492.0 (2026-11-12), the published bootstrap schemas, which describe remotely served configuration, required `command` or `platformOverrides` on a local (`stdio`) entry of `managedMcpServers`. That key lists the MCP servers that an organization manages, and `platformOverrides` holds values for individual operating systems.

The schemas caught an entry with neither field, but they did not look inside `platformOverrides`. The app could therefore still drop an entry that passed validation. Since v5.1231.0 (2026-11-10), for example, an entry without its own `command` was dropped on every device if `win32`, `darwin` or `linux` had other values, such as `args`, but no `command`. She had to review those blocks herself.